An engineering manager, Leila, is preparing an onboarding note for a new hire who will record Zoom video sessions on Linux servers. She wants to give him an example project to read, a guide and a place to look up classes.

The Video SDK Linux reference in the Zoom plugin, part of Anthropic's knowledge-work-plugins repository, names a resource for each need. For sample code it points to the GitHub repository `zoom/videosdk-linux-raw-recording-sample`, at https://github.com/zoom/videosdk-linux-raw-recording-sample. The official docs for the Zoom Video SDK for Linux are at https://developers.zoom.us/docs/video-sdk/linux/. The API reference is on a different host, at https://marketplacefront.zoom.us/sdk/custom/linux/.

Leila pastes the three links into her note, labelled sample code, official docs and API reference. She adds the developer forum that the plugin also lists, https://devforum.zoom.us.